**One floor, two ceilings: how interleaving moves the limit on a thinking budget**

A Claude API request with extended thinking carries a fixed budget in `thinking.budget_tokens`. Three errors govern the size of that number, and all are 400 `invalid_request_error` responses. One marks a floor: budgets under 1,024 are refused. The other two mark ceilings, and the ceiling that matters depends on interleaving.

Interleaving means that Claude thinks after tool results as well as at the beginning of a turn. By default, extended thinking produces thinking a single time per turn, at its start. The `interleaved-thinking-2025-05-14` beta adds thinking after tool results, on the models where interleaving works. Claude Opus 4.6 is outside that group.

When interleaving isn't in effect, the ceiling is `max_tokens`, and the comparison is strict. This request fragment fails, because equal values break the rule:

```json
{
  "max_tokens": 6000,
  "thinking": {"type": "enabled", "budget_tokens": 6000}
}
```

The error message begins "`max_tokens` must be greater than `thinking.budget_tokens`." Either side of the comparison can move: a `max_tokens` of 9,000 satisfies the rule, and so does a budget of 4,000.

With interleaving in effect, that comparison no longer applies. Under the interleaved thinking beta, the limit to respect is the model's context window. A budget above it produces this message:

```text
`thinking.budget_tokens` should not exceed maximum possible tokens in the context window.
```

The remedy is a budget no larger than the context window size. Here equality is allowed, unlike the `max_tokens` case.